The active profile of the Claude Platform `ant` CLI becomes `admin` when you sign in to a Claude Console organization with the `org:admin` scope under that profile name:

```bash
ant auth login --profile admin --admin
```

The change isn't limited to the shell where you typed the command, since your other shells use the same active profile. Any client there that relies on the active profile, the `ant` CLI being one, can run as an admin until you switch back.